A patent associate at a small firm is about to chart a client's asserted claims and wants to know which words the other side is likely to fight over before she maps anything. The `/claim-chart` skill in Anthropic's litigation-legal plugin (GitHub repository anthropics/claude-for-legal) covers this in Step 2 of patent mode, the claim construction check. It tells Claude to flag five kinds of disputed terms:

- coined terms or terms defined in the specification
- terms with prosecution history, meaning amendments, arguments or disavowals
- functional language such as "configured to", "adapted to" or "operable to"
- relative terms such as "substantially" or "about"
- computer-implemented terms

The check comes after the claims are parsed and before mapping begins, because a mapping can hold under one reading of a term and fail under another. The plugin's outputs are drafts for attorney review.